**Q: I'm just starting with tool use in TypeScript. Do I have to catch Claude's tool calls and run my functions by hand, and is Zod required?**

No on both counts. The Anthropic TypeScript SDK includes helper functions that create runnable tools, meaning tools that the SDK can execute for you. Pass them to `anthropic.beta.messages.toolRunner()`, which lives in the beta namespace, and it invokes them automatically.

For validating a tool's input, the helpers support three options: JSON Schema, Zod and Standard Schema. Zod is simply one choice. Its helper is `betaZodTool`, imported from `@anthropic-ai/sdk/helpers/beta/zod`, which takes a `name`, an `inputSchema`, a `description` and a `run` function.